**Continue with SSO** is the button that starts sign-in to the console of a self-hosted Claude Managed Agents server running with the mock sign-in provider. Open `http://127.0.0.1:8400/` in a browser on the machine that runs the Docker Compose stack, click the button, and select **alice**, the provider's demo administrator. The mock provider gives an administrator's token to anyone who reaches it and should only be used with throwaway data.